Ravi teaches photography workshops and wants a structured way to think through his own practice before advising students about AI. So far he has a pile of scattered opinions. Claude Academy's AI Fluency for Creative Work course gives him two lenses for analyzing a creative practice: the Value Lens and the Production Lens. The Production Lens covers Production Constraints, which are Time, Effort and Resources, and Technological Complexity, which is how technology acts on them. The course links the two by noting that the Value Lens matters more as constraints fall. Once Ravi finishes the Production Lens lesson, he has both lenses to apply to his work, and the lesson that follows introduces the 4D Framework.